**Remove this scope (Claude Tag)**

**Remove this scope** is an option that can appear in the **⋯** menu on a channel's page in the settings for Claude Tag, Claude's Slack app. Choosing it deletes that channel's sessions, memory, routines, and published artifacts, and Claude stays in the Slack workspace. It doesn't always silence Claude. If the workspace's own setting is on, or the workspace has no setting and the **Slack** page's setting is on, Claude keeps answering in the channel with the access it inherits from the workspace. Run `/remove @Claude` first to stop that.